# Decision record: one request or two for expense totals with Claude Sonnet 5.5

**Context.** We send trip reports to Claude Sonnet 5.5 on the Claude API and need per-category totals as JSON. Totaling figures takes a few steps of working out, as applying a rule or ranking items does. Claude Sonnet 5.5 often answers such tasks without thinking first, particularly at `low` and `medium` effort. What helps depends on whether the JSON comes from structured outputs or from a prompt instruction.

**Format.** Structured outputs are available to us, so we use them. The response text matches our schema and needs no parsing. Because it holds only JSON, thinking is the one place where the model can do the arithmetic, and accuracy can fall when thinking is skipped.

**Options.**

- *Two requests, one for the answer and one for the JSON.* In Anthropic's testing, this gave high answer accuracy and JSON compliance, at very high cost and latency. Rejected.
- *One request at `xhigh` effort with adaptive thinking.* This gives the highest accuracy on these tasks without any extra prompt line, and it uses more output tokens than `high`. Held in reserve.
- *One request at `high` with adaptive thinking and a closing system prompt line.* Chosen. The line is:

```text
Think the problem through before you answer.
```

**Token limit.** `max_tokens` must leave room for the thinking and the JSON together. Its ceiling is the amount we accept spending on one attempt. That cap matters most if we later lower effort, since at `low` and `medium` Claude Sonnet 5.5 occasionally keeps thinking until it reaches the limit.